**When the user types a reply instead of choosing**

Faced with clarifying questions from Claude Code, a user can skip the offered options and write a freeform message. Claude then receives "The user responded: ..." and doesn't get the usual list of answers. A Python Agent SDK application can spot this case in the `AskUserQuestion` tool's output, where the typed text is stored under the `response` key.

```python
def user_reply(result: dict):
    if result.get("response"):
        return result["response"]
    return result["answers"]
```